A teacher-turned-developer demos a lesson-planning team of agents, and the screen sits blank for two minutes while the research helper works. He wants every agent's words to appear as they are written.

Claude Managed Agents (beta header `managed-agents-2026-04-01`) supports this with one stream per thread, because a connection previews only the thread it reads. In Python (`anthropic>=0.118.0`), open the session-level stream with `event_deltas`, fold preview events into a snapshot using one accumulator per connection, and start a background watcher whenever `session.thread_created` announces a child. Attach immediately, since missed deltas are never replayed.

```python
import threading
from anthropic.lib.sessions import accumulate_managed_agents_event

BETAS = ["managed-agents-2026-04-01"]
PREVIEW = ("event_start", "event_delta", "agent.message")

def watch_child(thread_id):
    snap = None
    with client.beta.sessions.threads.events.stream(
        thread_id, session_id=session.id,
        event_deltas=["agent.message"], betas=BETAS,
    ) as s:
        for ev in s:
            if ev.type == "event_delta":
                print(ev.delta.content.text, end="", flush=True)
            if ev.type in PREVIEW:
                snap = accumulate_managed_agents_event(snap, ev)
            elif ev.type in ("session.thread_status_idle", "session.thread_status_terminated"):
                break

snapshot = None
with client.beta.sessions.events.stream(
    session.id, event_deltas=["agent.message"], betas=BETAS
) as stream:
    for ev in stream:
        if ev.type == "event_delta":
            print(ev.delta.content.text, end="", flush=True)
        if ev.type in PREVIEW:
            snapshot = accumulate_managed_agents_event(snapshot, ev)
        elif ev.type == "session.thread_created":
            threading.Thread(
                target=watch_child, args=(ev.session_thread_id,), daemon=True
            ).start()
        elif ev.type in ("session.status_idle", "session.status_terminated"):
            break
```